# When Claude Code asks before applying server-managed settings

Server-managed settings let an Owner on Claude for Teams or Claude for Enterprise configure Claude Code centrally from the claude.ai console. Some delivered settings can need the user's consent, which Claude Code collects through a security approval dialog.

## Sessions that skip the dialog

From v2.1.315, an interactive session that could show the dialog applies the delivered settings without asking when every one of these conditions is met:

1. The settings come from `api.anthropic.com`, fetched with a Team or Enterprise claude.ai login that `/login` or `claude auth login` saved.
2. The machine's MDM policy or managed settings file either leaves `forceLoginOrgUUID` unset or includes the login's organization in it.
3. On v2.1.337 or later, a machine with no `forceLoginOrgUUID` must also have `allowedAdminConsoleOrgUUIDs` unset or including that organization.

## Sessions that ask

Every other interactive session that can display the dialog asks first. This group includes sessions whose fetch uses an API key, the `CLAUDE_CODE_OAUTH_TOKEN` variable, or a Claude apps gateway sign-in. Rejecting the settings makes Claude Code exit.

Among the settings that trigger the question in those sessions are:

- Settings that execute shell commands, for example `apiKeyHelper`, `statusLine`, and `otelHeadersHelper`
- Any hook definition
- Certain delivered `env` variables, such as proxy and base-URL variables

## A notice that is not a dialog

Team and Enterprise users may see `Your organization may apply global configuration to Claude Code`. The message is a notice, and the user can keep working.